A bookshop owner works in Cowork and has linked her design account there instead of making raw web requests. Her nephew, who helps with the setup, asks which tool gives a link that will keep working. The canva-creator skill in Anthropic's small-business plugin maps four Canva MCP tools for use with Cowork's Canva connector in place of direct REST.

`export-design` answers his question: it returns a permanent download URL that is safe to embed. `get-design-thumbnail` returns a per-page thumbnail URL, more stable than the thumbnail in an autofill response but not permanent. `get-design` returns metadata only: title, owner, page count and thumbnail. For uploads from the owner's machine, the reference lists `upload-asset-from-url`, which returns an `asset_id` and takes one URL per call.